**What comes back from `POST /v1/user_profiles/{user_profile_id}/action_urls`?**

I'm defining a typed response model for our Claude API client. What object does the action URL call return, and which fields should my type have?

**Answer:** The Create Action URL endpoint returns a `UserProfileActionURL` object, which represents a URL to give to the person who takes the requested action. Model three fields:

- `type`: the object type, always `user_profile_action_url`.
- `expires_at`: a date-time string in RFC 3339 format that says when the URL stops working.
- `url`: a string with the link itself, which anyone who holds it can open until `expires_at`.

Because `type` never varies, you can declare it as the literal `"user_profile_action_url"`.